**Q: What else was Reversia planning to build with Claude?**

Anthropic's case study on Reversia, the Shopify translation platform, described two roadmap items. Both were plans at the time, not finished features.

The first was automatic quality scoring. Claude would evaluate its own translations before publication and flag segments that fall below a confidence threshold, so merchants would review only what needs attention.

The second was persistent brand memory, which the case study said would come soon. It would let the system learn each merchant's preferences over time and make translations progressively more on-brand without additional configuration of the glossary, which is Reversia's set of merchant-defined translation rules.